An `ANTHROPIC_MODEL` environment variable, or a model picked earlier, can put a Claude Code session on a smaller model than intended. The symptom may be answers that feel less capable than usual even though no error is displayed. To rule this out, verify that the active model is the one you expect by running the `/model` command.